**Who stores session data, and for how long, if I compare Compliance API sessions with OpenTelemetry logs?**

It depends on the source. Anthropic holds both kinds of Claude Enterprise Compliance API sessions. Local sessions, which run on users' machines, are kept for 6 years by default. If the organization has set a finite custom conversation retention period, that period applies instead, and organizations with HIPAA readiness enabled get 30 days. Remote sessions, which run in the cloud, have no default retention period. OpenTelemetry logging for Cowork and Claude Code works differently: the logs are stored on your own infrastructure, and your own policies decide how long they stay.